During a code review, Kenji looks at a junior colleague's startup code for a Linux tool that captures raw video, shared-screen data and audio from Zoom sessions. He wants a reference for which settings should be filled in at initialization.

The quick start in the Zoom plugin's video-sdk/linux skill fills a `ZoomVideoSDKInitParams` for the Zoom Video SDK with a domain, a logging switch, a log file prefix and three memory modes:

```cpp
ZoomVideoSDKInitParams init_params;
init_params.domain = "https://zoom.us";
init_params.enableLog = true;
init_params.logFilePrefix = "bot";
init_params.videoRawDataMemoryMode = ZoomVideoSDKRawDataMemoryModeHeap;
init_params.shareRawDataMemoryMode = ZoomVideoSDKRawDataMemoryModeHeap;
init_params.audioRawDataMemoryMode = ZoomVideoSDKRawDataMemoryModeHeap;

sdk->initialize(init_params);
```

The domain is `"https://zoom.us"`, `enableLog` is `true`, and `"bot"` is the example's prefix. The video, share and audio raw data memory modes all take `ZoomVideoSDKRawDataMemoryModeHeap`. The skill lists this among its critical gotchas: "Always use heap mode for raw data". Kenji notices that the colleague set only the video mode and asks for the other two.